**Getting company plugins on a machine without Cowork**

Ren, a data engineer, works on a device where Cowork isn't available. His company runs Claude Desktop as a third-party (3P) deployment, and its administrators have configured a plugin marketplace, a catalog that staff install plugins from. Ren had been asking teammates to describe what their plugins did so that he could imitate it in prompts.

That workaround became unnecessary with Claude Desktop v1.44121.1 (2026-09-02). For 3P deployments, the release added installing and updating plugins from admin-configured marketplaces on devices where Cowork isn't available. Both actions can be done from the Code tab or from the Cowork tab.

Ren installs the plugin he needs from the Code tab, where he already works, and returns there to update it.